**Code review: questions on the EFS bucket policy**

A reviewer is reading the bucket policy in the Terraform file that sets up an Amazon S3 bucket for Enterprise Frontier Safeguards (EFS) on Claude Platform.

```hcl
{
  Sid       = "NobodyHardDeletesSlabVersions"
  Effect    = "Deny"
  Principal = "*"
  Action    = "s3:DeleteObjectVersion"
  Resource  = ["${local.bucket_arn}/slab/*", "${local.bucket_arn}/safeguards-data/slab/*"]
}
```

**Reviewer:** The principal is `*`. Does it bind our administrators?

**Author:** It does. While it stands, no request permanently deletes a version in those two retained-data folders. Lifecycle expiry keeps working. Emptying the bucket requires taking this statement out first.

**Reviewer:** Could our Terraform role be called `anthropic-efs-deployer`?

**Author:** It would be locked out. `OnlyThisStacksAnthropicRoles` and `NoAnthropicRoleUnderAPath` refuse every S3 action to roles named `anthropic-efs-*`. The exception is a role in this AWS account, without a path, fitting `anthropic-efs-<role_digest>-*`, where `role_digest` is this bucket's 20-character value. Keep that prefix out of our role's name and path.

**Reviewer:** Why is there an Allow for `s3.amazonaws.com`?

**Author:** `S3DeliversInventoryReports` lets S3 write into `inventory/` and `safeguards-data/inventory/`. It checks `aws:SourceAccount` and `aws:SourceArn` against this account and bucket, and requires the `bucket-owner-full-control` ACL. The reports come from four daily Parquet inventories of all object versions: `anthropic-slab` and `anthropic-media` go to `inventory`, while `anthropic-safeguards-slab` and `anthropic-safeguards-media` go to `safeguards-data/inventory` in this same bucket.

**Reviewer:** And unencrypted connections?

**Author:** `RequireTls` rejects them, since it denies all S3 actions when `aws:SecureTransport` is false.